**Writing eval cases for an agent built on the Claude API**

An eval is a set of test cases, plus a grader, used to compare models, prompts or configurations. When the system under test is an agent on the Claude API, three properties of the cases determine whether the score says anything about real use.

The first is how much of the work the prompt gives away. A case that asks an agent to diagnose or fix a problem should describe the symptom in the way a user would plausibly report it, and leave the agent to fetch everything else. Once the prompt contains the relevant log line, the name of the failing test or the file at fault, the investigation has already been done for the agent. The score then reflects whether the model can read a hint, when the intended question was whether it can find one.

The second is interaction shape, meaning whether the case is one exchange, a long conversation or an agentic run. An eval made of single-turn cases will miss effects that show up only in long multi-turn or agentic settings. The reverse holds too: a long agentic eval does not capture what appears only in single-turn use.

The third is the distribution of the cases. Take a handful of them and set them beside production traffic to see whether they resemble what the application really receives. Where the eval plainly departs from that traffic, in content or in shape, state the difference up front. People reading the results can then judge how far the numbers carry over to production.